**Q: Our finance dashboard needs to store the limit details each time we approve a spend increase with the Claude API. What fields will I find on the limit itself?**

Read the `spend_limit` object in the response from the beta Approve Spend Limit Increase Request endpoint. It represents a cap on metered spend for one scope and period, and the field is nullable. The object has `"type": "spend_limit"` plus `id`, `amount`, `auto_raise`, `currency`, `is_enabled`, `period`, `scope`, `created_at` and `updated_at`.

`amount` is a string in the minor unit of `currency`, so `"50000"` in USD is $500.00. `scope` says what the limit applies to, and a per-user scope looks like this:

```json
"scope": {
  "type": "user",
  "user_id": "user_01WxYzAbCdEfGhJkMnPqRsTu"
}
```